A job board on the Start usage tier has 250,000 listings for Claude to rewrite in a house style, and the developer hopes to send them in a single submission. The Message Batches API handles this work within limits that depend on the tier. A batch request is one part of a Message Batch, and RPM means requests per minute.

| Tier | RPM | Batch requests in processing queue | Batch requests per batch |
| --- | --- | --- | --- |
| Start | 1,000 | 200,000 | 100,000 |
| Build | 2,000 | 300,000 | 100,000 |
| Scale | 4,000 | 500,000 | 100,000 |

No listed tier allows more than 100,000 batch requests per batch, so the listings need at least three batches. On Start, two full batches fill the 200,000 queue, and the last 50,000 listings wait until enough requests are processed. On Build or Scale, all 250,000 fit in an otherwise empty queue together.